**The C# `with` expression inside `WithOptions`**

A `with` expression is a convenient way to construct the modified options that `WithOptions` needs in the Anthropic C# SDK. The method's argument is a lambda, and in its body the expression names only the properties being changed. This Claude API call changes two of them, using an existing `AnthropicClient` named `client` and a `MessageCreateParams` named `parameters`:

```csharp
using System;

var message = await client
    .WithOptions(options =>
        options with
        {
            BaseUrl = "https://example.com",
            Timeout = TimeSpan.FromSeconds(42),
        }
    )
    .Messages.Create(parameters);
```